**How do I stop edits to a custom Agent Skill from changing my live app?**

Pin the version. A custom Agent Skill is a folder of instructions, scripts and resources that you upload to the Claude API, and each update becomes a new version with its own ID. For production, put a specific version ID in the `version` field of the Skill's entry in the Messages API `container` parameter. Updates to the Skill then never alter your deployed behavior, because requests keep running the version you named.

In Python, the `container` value to include in the request is:

```python
container = {
    "skills": [
        {
            "type": "custom",
            "skill_id": "skill_01AbCdEfGhIjKlMnOpQrStUv",
            "version": "skver_01AbCdEfGhIjKlMnOpQrStUv",
        }
    ]
}
```

To adopt a newer version, change that `version` value yourself.